**Coming back to a task left on a remote machine**

After leaving Claude Code working on a remote machine, you pick the work up by opening its SSH session in Claude Desktop. What you do next depends on what the session displays. `Claude can’t edit files` calls for a new session. If the task ended early, for instance with `Claude Code on <host> stopped when its sign-in ended`, either send a message or select **Try again**.